# Worked example: a 300 MB batch request from a C# service

A C# service submits a 300 MB request to the Batch API on the first-party Claude API. The call fails with status 413, `request_too_large`.

**Compare the size with the limit.** The first-party maximums are as follows.

| Endpoint type | Maximum request size |
| --- | --- |
| Messages API | 128 MB |
| Token Counting API | 128 MB |
| Batch API | 256 MB |
| Files API | 500 MB |

The request is 44 MB over the Batch API's maximum. Cloudflare rejects it before it reaches the API servers.

**Check whether the SDK retries.** An `x-should-retry` header of `true` or `false` decides when present. Otherwise the SDKs retry connection errors, timeouts, 408, 409, 429, and 500 and above, with the Go SDK retrying some create methods in fewer cases. A 413 isn't on that list, so the service splits the work into smaller requests.

**Catch the right class.** In `Anthropic.Exceptions`, 413 maps to `AnthropicContentTooLargeException`. Its 4xx companions are `AnthropicBadRequestException` (400), `AnthropicUnauthorizedException` (401), `AnthropicForbiddenException` (403), `AnthropicNotFoundException` (404), `AnthropicConflictException` (409), `AnthropicUnprocessableEntityException` (422), and `AnthropicRateLimitException` (429). On the server side, `AnthropicGatewayTimeoutException` is 504 and `AnthropicOverloadedException` is 529. The service adds `Anthropic5xxException` for any 5xx and `Anthropic4xxException` for any 4xx, comparing `StatusCode` there to spot a status such as 402 that has no class.

**Plan the error log.** The Claude API returns errors as JSON, with `type` and `message` always inside a top-level `error` object and a `request_id` for tracking and debugging. A missing resource, for example, has the type `not_found_error`. The log stores `type` as open-ended text, because the API versioning policy permits new `type` values and expanded values within these objects.